**Decision guide: choosing eval data for an enterprise AI agent**

Anthropic's forward deployed engineering (FDE) team set out its agent-building playbook in an article by Abby Sticha dated December 7, 2026. Step 07, "Create the evals," measures the agent against a golden dataset, meaning real cases that pair the inputs the agent sees with the outputs the work should produce. Where those cases come from depends on the access a team has.

*Read access to live systems is available.* Take a snapshot of every production system the agent reads, covering all cases in a period. The FDE team calls this the best starting point and prefers it to past cases that subject matter experts (SMEs) pick and export by hand. The engineers give three reasons. The team avoids tuning the agent on offline data and then reworking it for live data, production environment setup happens before the build rather than after it, and SMEs spend their time reviewing outputs rather than crafting test cases.

*Live read access will not arrive early.* Begin with historical cases and have SMEs annotate the reasoning behind each outcome. The build gets moving, but the playbook warns that this usually creates more work later in production shadow mode, where the agent runs on live cases without its outputs being acted on. Historical records lean toward the common paths and rarely include the reasoning.

*Synthetic data is on the table.* The engineers advise against relying on it beyond first prototypes, because good eval quality is hard to reach with it. They consider sanitized and masked historical data the better option, since it retains the structure and messiness the agent will actually face.